**What the responses look like**

Yusuf is hand-writing a Model Context Protocol (MCP) server for a school's timetable system, so that agents learn about room changes. Reaching the response handlers, he starts sketching a custom envelope for the subscription-related methods and wonders how to mark the kind of result.

No custom envelope is needed. In the MCP Events extension (SEP-3415, created 2026-10-05, for protocol revision `2026-07-28` and later), every result the extension defines is a standard `Result` and carries `resultType: "complete"`. The convention applies throughout the extension, so results of methods such as `events/list` and `events/poll` follow it:

```jsonc
{
  "result": {
    "resultType": "complete",
    // Other response fields...
  },
}
```

Yusuf can set this field once in a shared helper and assert on it in his tests.